**Q: Our Claude agent has run without a single thinking-related error, and we're about to move to a new organization. That proves our history handling is clean, right?**

It doesn't prove that. Claude's preserved-thinking prefix check asks whether the conversation before a replayed `thinking` block is unchanged, and with `prefix_mismatch_behavior` unset, a mismatch can be only recorded as `thinking_mismatch_allowed`, with no error raised. One result promises nothing about later requests, including those moved to a new organization or cloud account. A harness whose edits have gone unnoticed can start returning 400s. Find and fix the places where your code changes sent history, or set `prefix_mismatch_behavior` explicitly so you aren't relying on a default.